**`inferenceModels`: one version per model ID**

`inferenceModels` became stricter in Claude Desktop v5.1231.0 (2026-11-10) on third-party (3P) deployments: each model ID in it was changed to allow only the version that it names. As a result, `claude-opus-5` no longer also allowed `claude-opus-5-5`. On the Claude API, a list made up only of retired Opus 4 or 4.1 models stopped starting sessions, so a current model has to be listed.